A research team's review app shows only a file path and a few preview lines where a connector's response should be. Its developer wants the longer text. The app reads remote session transcripts through the Compliance API (`/v1/compliance/apps/sessions/remote/{session_id}/messages`), available to Claude Enterprise organizations.

In some organizations, a connector result can be saved to a file instead of being written in the conversation. The `tool_result` block then holds the file's path and a short preview, and it ends with one or more `text` entries. Each entry has the line `[Text from file <path>]` and then saved text. The app should read to the end of the block and collect every such entry, since there can be several. These entries can also be missing, for example when the result was too long to show in the conversation, so the app must handle their absence.